To have `claude-opus-5-6` discover a weather tool on demand from Python, a developer keeps the tool's usual `name`, `description` and `input_schema` and adds one key, `"defer_loading": True`. Beside it in `tools` goes a short entry holding nothing but a `type` and a `name`. That two-key entry turns on the Claude API's tool search tool, here in its Regex variant, where Claude searches with regex patterns:

```python
client = anthropic.Anthropic()

weather_tool = {
    "name": "get_weather",
    "description": "Get the weather at a specific location",
    "input_schema": {
        "type": "object",
        "properties": {"location": {"type": "string"}},
        "required": ["location"],
    },
    "defer_loading": True,
}

response = client.messages.create(
    model="claude-opus-5-6",
    max_tokens=2048,
    messages=[{"role": "user", "content": "What is the weather in San Francisco?"}],
    tools=[
        {"type": "tool_search_tool_regex_20251119", "name": "tool_search_tool_regex"},
        weather_tool,
    ],
)
```